For the main agent in Anthropic's Agent SDK workshop (anthropics/agent-sdk-workshop, Python) to have a shared-library sub-agent as an option when calling the `Task` tool, that sub-agent has to be enabled in the breakout you are running. Open the breakout's `config.py`, put the specialist's name in the list of enabled sub-agents, and run again. That list is named `SUBAGENTS`, and this version includes a newly added translator:

```python
SUBAGENTS = ["researcher", "translator"]
```